The primary-owner restriction on `POST /v1/organizations/users/{user_id}/sign_out`, the beta Admin API sign-out for Claude Enterprise members, blocks an organization from signing out its own primary owner. It considers only the member's role in the organization that makes the request. A member who is primary owner of a different organization isn't protected by it, so a key with the `write:members` scope can sign that member out.